"Accessing Claude with the API" is the opening module of the Claude Academy course "Claude on Google Cloud". Its lessons are Accessing the API, Vertex AI Setup, Making a request, Multi-turn conversations, System prompts, Temperature, Response streaming, Controlling model output and Structured data. The module finishes with the "Quiz on accessing Claude with the API".